**Timeline: who controls Claude Code's environment at each stage**

This sequence follows a session in which sec-default is seated. sec-default is the mod inside Claude Code that refuses a person's installed plugins any `$.env.set` write or unset of a protected, or pinned, variable.

**Before launch.** The environment belongs to the person. The mod's README states that they may set `PATH`, `LD_PRELOAD` and `CLAUDE_CODE_SHELL_PREFIX` before launch and in their own settings files. Every child starts from that environment, and a managed hook is no exception.

**While plugins load.** The pins are already in force. From the first admission until the set of plugins serves, an operation a plugin makes is raised through the plugins admitted so far, with sec-default first. That includes an operation the plugin left running between the load's steps. A person's `plugin.register` hook that tries to write a pinned variable is refused during the load exactly as it would be later.

**While the session runs.** A person's plugin may write a variable that is not pinned by name and that managed `env` does not set. Bash, MCP servers, `$.process.run` and the person's own hooks started after that point inherit the written value.

**At a later load or launch.** Nine variables move where policy and sign-in are read from, and a write to one of them would point that later load or launch at another policy. sec-default refuses a person's plugin those writes on every build, regardless of what managed settings hold. It refuses the same for the launcher's variable, but only where policy names a launcher.